**Say my upgrade payload for a managed agent contains neither `speed` nor `effort`. What values do I end up with?**

The two settings reset differently in Claude Managed Agents (beta).

`speed` becomes `"standard"`. Its `"fast"` value runs the model in fast mode at premium prices, so an agent that was fast stops being fast unless the update sends `"fast"` again, on a model that supports it.

`effort`, the model's effort level, takes a default level for the new model, provided that model accepts an effort level at all. That default might not equal the one the same model uses on the Messages API, so experience from there won't reliably predict it. Pick the level anew, starting from the new model's recommended level, and send it explicitly. C# and Go name these fields `Speed` and `Effort`.